**Which computer use tool type goes with Claude Haiku 5.5?**

*Terse version: desktop agent, currently Haiku 4.5, deployed on both the Claude API and Amazon Bedrock. What do I declare?*

Declare the toolset:

```json
{ "type": "computer_toolset_20260801" }
```

Claude Haiku 5.5 supports computer use through `computer_toolset_20260801`. The tool your Claude Haiku 4.5 agent uses, `computer_20250124`, cannot come along: a request to Claude Haiku 5.5 that declares it returns a 400 error. Your Bedrock deployment has one more choice. On Amazon Bedrock, Claude Haiku 5.5 also accepts the `computer_20251124` tool when the request sends the `computer-use-2025-11-24` beta header. Note the dates in those two tool names, since they look alike: `20250124` fails, while `20251124` is the Bedrock alternative.